"Do I pass the ID, or some kind of object?" asked a new hire at a wedding-seating planner after finding three different session calls in the codebase. All three are valid in Claude Managed Agents (beta), where a session is an agent instance within an environment. The `agent` parameter of a session create request takes one of these forms, shown as Python values:

```python
agent.id
{"type": "agent", "id": agent.id, "version": 1}
{"type": "agent_with_overrides", "id": agent.id, "system": None}
```

The plain ID string creates the session with the latest agent version. The object with `type: "agent"` pins the session to a specific version. The object with `type: "agent_with_overrides"` is the one that alters parts of the configuration for a single session; here it clears the system prompt. When one couple's plan needs different settings, the third form is the one to use.